Where you began decides where you go next, when the network's HTTP forward proxy is ready and your Claude Enterprise MCP tunnel install is new, with no failed setup behind it. Started on the steps for an extra cluster or host? Pick up Add a cluster or Add a host at your stopping point. In any other new install, the rest of the job, prompt revocation of any setup token after setup passes included, is handled by starting or resuming Set up with Helm or Set up with Docker Compose.